**I've never built an agent before. What's the easiest way to try Claude Managed Agents?**

There are two routes: Claude Code, Anthropic's agentic coding tool, and the Claude Developer Console at platform.claude.com.

The Console has a quickstart that lets you begin from an agent template or describe an agent in plain language. From there you turn it into a production-ready agent that, per Anthropic, you can secure and deploy in minutes. A few steps into the quickstart, the agent is created, its environment (the execution context it runs in) is configured, and a session is live, with the console streaming the run as it happens.